**Our team does a lot of back-and-forth in comments and our folders are a mess. Does the Productboard connector for Claude have anything for either?**

It has tools for both. For comments and mentions, the connector lists four:

- `documents_create_comment`
- `documents_get_comments`
- `documents_reply_to_comment`
- `documents_resolve_mention`

For organizing items, it lists three:

- `documents_create_folder`
- `documents_move_item`
- `documents_rename_item`

All seven sit in the `documents_` group, which holds 13 of the connector's 24 tools. The connector links Claude to Productboard, the product management platform for feedback, feature planning and specs, and Claude sees only what you can see there. A workspace admin has to turn on MCP access first.